The Slack extension of the Sentry autofix quickstart (anthropics/claude-quickstarts), listed in its CLAUDE.md as "Tell the team", posts the URL of a newly opened pull request to Slack. The post is made from the `pr_opened` branch in `handleCustomTool`, on the host, which is the Node server that creates Managed Agents sessions and answers the agent's custom tool. The host sends the message with text that the host writes. The session itself is not given a Slack tool.